**Q: All I get back is `401 authentication_error: Authentication failed`. Azure managed identity, and I never touched the issuer's lifetime setting. Bad credentials?**

Look at that untouched setting first. An Anthropic federation issuer accepts JWTs with a lifetime of 1 hour by default, while Azure managed identity tokens can span up to 24 hours from `iat` to `exp`. The default rejects them, and the exchange at `POST /v1/oauth/token` fails with exactly that opaque response.

Set `max_jwt_lifetime_seconds` on the issuer to `86400`. Be aware that a leaked Microsoft Entra token then stays exchangeable for longer.

Issuer, audience and claim name mismatches produce the same `401`. The authentication history page in the Claude Console (`platform.claude.com/keys/workload-identity?tab=history`) shows the deny reason.